Opting in once is not enough for a hand-built Claude API message thread (beta). Turn one, turn two and turn fifty all have to declare the beta, and the collection of betas declared on the first turn cannot grow or shrink later in that thread. The header value to declare is `message-threads-2026-08-12`. Python callers supply it like this on a continuing turn, where `first` is the earlier response:

```python
thread={"type": "continue", "previous_message_id": first.id},
betas=["message-threads-2026-08-12"],
```

Only the SDK thread helper, which builds thread requests for you, adds the header automatically.